**The `resource` field of `inferenceIdpOidc` and `inferenceGatewayOidc` in Claude Desktop**

`resource`, a field of the Claude Desktop managed sign-in objects `inferenceIdpOidc` and `inferenceGatewayOidc`, was widened in v2.9939.2 (2026-09-24). Besides a web address, it accepted an identifier with a scheme of its own, such as an AD FS relying-party identifier (`urn:…`), which is sent to the identity provider exactly as written. A value with no scheme is still sent as `https://<value>`. Earlier releases accept only a web address. Given such an identifier, they ignore the whole sign-in object, not just `resource`, so deploy one only once every device has updated.